To keep Windows from running a Ralph loop's Stop hook under WSL bash, the hook's command can name Git Bash directly. The replacement line puts the full path to `bash.exe` in escaped quotes, followed by the script:

```json
"command": "\"C:/Program Files/Git/bin/bash.exe\" ${CLAUDE_PLUGIN_ROOT}/hooks/stop-hook.sh"
```

This line goes into the cached plugin's `hooks/hooks.json`. It is the workaround that the README of the Ralph Loop plugin for Claude Code gives for the Windows hook failure.